Lena is rebuilding a colleague's shell one-liner inside her team's HTTP client, and she has to fill in the header table by hand. The call sets up a new team space for a retailer that uses Claude on Google Cloud, Anthropic managed. She wants a checklist so that nothing gets dropped.

The operation is Create Workspace in the Claude API (beta API reference). Its Google Cloud example sends three headers:

```bash
-H 'Content-Type: application/json' \
-H 'anthropic-version: 2026-10-21' \
-H "Authorization: Bearer $(gcloud auth application-default print-access-token)"
```

The first declares the body as JSON. The second sets the API version to `2026-10-21`. The third carries a bearer token produced by `gcloud auth application-default print-access-token`. In her client, Lena runs that `gcloud` command and puts its output after `Bearer`. If she later adds the `inference_data_privacy` body field, she also needs `efs-2026-10-01` in an `anthropic-beta` header.